To learn which version a change produced in Claude Managed Agents, Java code keeps the result of the update call. Changing an agent's definition creates a new version, and the SDK's beta method `client.beta().agents().update(...)` hands back the agent as updated. With that result stored as `updatedAgent`, the new version comes from `updatedAgent.version()`. The code assumes an existing `agent` and an import of `com.anthropic.models.beta.agents.AgentUpdateParams`.

```java
var updatedAgent = client.beta().agents().update(agent.id(), AgentUpdateParams.builder()
    .version(agent.version())
    .system("You are a helpful coding agent. Always write tests.")
    .build());
var newVersion = updatedAgent.version();
```